Receiving the credit token fields on a Claude API refusal takes any one of four betas: `server-side-fallback-2026-06-01`, `server-side-fallback-2026-07-01`, `fallback-credit-2026-06-01` or `fallback-credit-2026-07-01`. The retry that redeems the token needs one as well, and it doesn't have to repeat the first request's choice. Passing the token in object form, or reading the redemption outcome in `usage.fallback_credit`, narrows the choice to a single beta. Three of the four lack those capabilities, and the one that has them is `fallback-credit-2026-07-01`.